A company selling dispatch software for elevator technicians lets each customer pick a Claude model. The assistant updates its instructions mid-job, sends one-turn reminders and gains tools when a technician connects a diagnostic device. The developer wonders whether three separate compatibility checks are needed to keep the prompt cache safe.

One list covers all three on the Claude API. Mid-conversation system messages, system messages with `clear_at: "next_user_message"` (reminders scoped to a turn) and `tool_addition` / `tool_removal` blocks are available on Claude Opus 4.8, 5, 5.5 and 5.6, Claude Fable 5, 5.1 and 5.2, Claude Mythos 5, 5.1 and 5.2, Claude Sonnet 5.5 and 5.6, and Claude Haiku 5.5. Claude Sonnet 5 is not on it.

Headers still differ. Plain system messages need none, reminders need `mid-conversation-system-clear-at-2026-08-21`, and tool blocks need `mid-conversation-tool-changes-2026-07-01` or `inline-tools-2026-09-15`. The cache-preserving effort change has its own, shorter model list.